**An advisor that stops working after an Opus 4.6 upgrade**

A request that paired a `claude-opus-4-6` executor with a `claude-sonnet-5`, `claude-haiku-5-5` or `claude-opus-4-6` advisor returns `400 invalid_request_error` once the top-level `model` becomes `claude-opus-4-7` or `claude-opus-4-8`. In the Claude API's beta advisor tool, those two executors also reject `claude-sonnet-4-6`. The fix is to set the tool definition's `model` to `claude-opus-4-7`, `claude-opus-4-8`, `claude-opus-5`, `claude-opus-5-5`, `claude-opus-5-6`, `claude-sonnet-5-5`, `claude-sonnet-5-6`, `claude-fable-5`, `claude-fable-5-1`, `claude-fable-5-2`, `claude-mythos-5`, `claude-mythos-5-1` or `claude-mythos-5-2`.